**Telling Claude Code what a new plugin is called**

A first plugin can state its name, a description, a version, and an author to credit in a few lines of JSON:

```json
{"name": "my-first-plugin", "description": "A greeting plugin to learn the basics", "version": "1.0.0", "author": {"name": "Your Name"}}
```

These lines go in the `.claude-plugin/` folder of the plugin's directory, at the path `my-first-plugin/.claude-plugin/plugin.json`. Claude Code calls this file the plugin's manifest.